Does an approval script need a second call to learn how much a requester has spent? Normally it does not. When the Spend Limits API (Claude Enterprise organizations only) returns a pending request for a higher spend limit, the request already shows the effective limit that applies to the member now and their spend so far in the current period. Both live values arrive in the `spend_summary` field. One exception matters: if the summary could not be computed, `spend_summary` might be `null` even though the request is pending.